**Support reply: fetches fail although the site is on the allowlist**

Hello Tomas,

Thanks for sending the `web_fetch` entry from your Claude Managed Agents toolset (beta header `managed-agents-2026-04-01`):

```python
{"name": "web_fetch", "allowed_domains": ["www.example.com"]}
```

You reported that fetches of pages on `example.com` and `api.example.com` fail, while pages on `www.example.com` load. The list explains this. `allowed_domains` names the only hosts the tool can reach, and each entry covers its own host plus that host's subdomains. The `www.` prefix makes a subdomain like any other, so your entry leaves out the parent `example.com` and the sibling `api.example.com`. Replacing it with `example.com` covers all three hosts. The capital letters you noticed in some URLs are not the cause, because hostnames are compared without regard to case.

Your event log confirms the diagnosis. A fetch outside the list hands the agent an error result, and the `agent.tool_result` event shows `is_error: true` with the code `url_not_allowed` in its content. You will not see that event for a list on `web_search`, which drops disallowed results from its output.

You also asked about adding your staging hosts, `localhost` and `preview.local`. Neither can be listed. The API refuses `localhost` and every host that ends in `.localhost`, `.local`, `.internal`, `.localdomain` or `.invalid`, in `allowed_domains` and in `blocked_domains` alike. Both web tools run on Anthropic's servers, not in the sandbox.

Best regards,
Developer Support